**Q: Can I embed the secret in my Android build and sign Zoom Meeting SDK tokens on the device? It would save me writing a server.**

The partner-built Zoom plugin in Anthropic's knowledge-work-plugins repository rules that out. The first guardrail of its Android Join/Start Pattern says, "Do not hardcode secret in app." Signing is assigned to the backend instead. For an attendee joining a meeting, the backend creates a short-lived SDK signature/JWT. For a host starting one, the backend resolves the host token (`ZAK`) and a role-aware signature. The app's duties in the pattern are the later steps, such as initializing the SDK and executing the join or start flow.